**Which languages can I pick for live captions in the Zoom Video SDK for Web?**

Languages are chosen from the `LiveTranscriptionLanguage` enum, imported from `@zoom/videosdk`. The live transcription guide in the Zoom plugin for Claude, a partner-built plugin in Anthropic's knowledge-work-plugins repository, lists ten values: English, Spanish, French, German, Italian, Portuguese, Russian, Chinese, Japanese and Korean.

```typescript
LiveTranscriptionLanguage.English
LiveTranscriptionLanguage.Spanish
LiveTranscriptionLanguage.French
LiveTranscriptionLanguage.German
LiveTranscriptionLanguage.Italian
LiveTranscriptionLanguage.Portuguese
LiveTranscriptionLanguage.Russian
LiveTranscriptionLanguage.Chinese
LiveTranscriptionLanguage.Japanese
LiveTranscriptionLanguage.Korean
// ... and more
```

That list is partial. The closing comment, "... and more", signals that the enum holds further values, so a language missing from these ten is not necessarily unavailable. The same enum values are passed to both `setSpeakingLanguage()` and `setTranslationLanguage()`.